**Do I get a say in how my Claude plugin installs for coworkers?**

*Our Owner set publishing to need a review. I'd love my plugin to be there for people by default. Can I choose that?*

You can propose it, though the reviewer can overrule you. When your Claude organization's **Publishing** setting is **Requires review**, selecting **Publish to org** submits the plugin for review, and you propose how it installs for members. The three choices are **Available to install**, **Installed by default**, and **Required**. The reviewer sees what you proposed and can change it before approving, so the plugin may be published with a different option from the one you picked. This applies on Team and Enterprise plans.